The progress log of a board-game café's reservation tool shows "Using tool" and then nothing more. Its PHP code prints each event from the Claude agent's session and never sends anything back after the first message.

One thing to check is the permission policy. In Claude Managed Agents (the `$client->beta` calls of the PHP SDK, version 1.0.0 or later for this syntax), the café's toolset was created with:

```php
permissionPolicy: BetaManagedAgentsAutoPolicy::with(),
```

That object takes no arguments and selects the `auto` policy, under which a tool call can pause until the application answers it. Picking `auto` therefore commits the developer to approval-handling code in the event-streaming loop. A waiting call arrives as `agent.tool_use` or `agent.mcp_tool_use` with `evaluatedPermission` equal to `'ask'`. If no one is watching the run, the loop answers `deny`, and a blanket `allow` for every pause is never acceptable.